# Review note: a plan for handing web work to Claude's built-in browser

**The plan under review.** Devon wants Claude Desktop's built-in browser, the panel where Claude browses beside the conversation, to handle a weekly routine: import cookies for every site, compare prices across unfamiliar shops, place an order, pay a bill from his bank account, and run all of it unattended.

**Importing everything.** Cookies should be imported only for the sites a task needs. Devon should clear the rest before confirming the import.

**Paying from the bank account.** Remove this step. Anthropic strongly advises against using the built-in browser or Claude in Chrome (the extension for a person's own Chrome) to manage or take actions involving sensitive information such as financial accounts, medical information, or other people's personal data. Devon should handle payments, banking, and medical accounts personally, in his own browser.

**Unfamiliar shops, unattended.** A webpage can hide instructions meant to redirect Claude, an attack called prompt injection that can target any AI agent acting in a browser. The built-in safeguards reduce this risk but can't remove it. Starting with trusted sites is the better course. An order has real consequences, so Devon should stay close to that part and stop the task if something looks off.

**Missing cleanup.** After signing in to a site he doesn't want Claude to use again, Devon should clear his browsing data. He can also check which sites he has allowed by opening the browser panel's **⋮** menu and selecting **Manage allowed sites**.